Use of the web search tool in the Claude API depends on what the request needs. A supported model such as `claude-opus-5-6` searches for information that is current, changing or outside its training data: recent events, news, announcements, prices, rates, scores, statistics, and organizations, people or products that might have changed. An explicit request to look something up also triggers a search. The model answers directly for established facts, math, science fundamentals, coding concepts, creative writing, brainstorming, greetings, and analysis of content already in the conversation.